**`ANTHROPIC_BASE_URL`, a proxy, and a missing key**

*My shell profile exports `ANTHROPIC_BASE_URL` for our proxy and `ANTHROPIC_API_KEY` for the key. After installing `ant` 2.0.0 the proxy claims no key arrived. Would piping the key in help?*

Piping won't change it. Version 2.0.0 of the `ant` CLI, the first to use Claude API version `2026-10-21`, puts the key in `Authorization` whether it comes from `ANTHROPIC_API_KEY` or from `--api-key-stdin`. A proxy that looks for `X-Api-Key` finds nothing there.

Change the proxy to read the key from `Authorization`. The same advice holds when the proxy or gateway is selected with the `--base-url` flag instead of the environment variable.

To confirm what the CLI sends, add `--debug`. The request log now prints `Authorization: Bearer <REDACTED>` where it used to print `X-Api-Key: <REDACTED>`.